Two numbers are needed to state what one completed task costs on the Claude API, and they come from different places. The count of tasks comes from the application's logs or from the developer who runs it. The dollar amount can be had for free from history, through the usage and cost reports, which report spend but cannot fill in the task count for the division.